**Q: If Claude queries CAISey for me through the Claude for Financial Advisors plugin, those questions land in my own CAISey history, don't they?**

A: Yes. According to the plugin's file `providers/cais/ask-caisey.md`, each call to the `ask_caisey` tool opens or continues a thread in the signed-in advisor's own history with CAISey, CAIS's assistant. The file also says that nothing in that history marks a question as sent by Claude, so it appears as one of your own threads. Because of this, Anthropic's plugin has every question worded to read the way the advisor would ask it.